`max` and `xhigh` are the two highest effort levels in the Claude API, and not every Claude model supports them. Effort sets how many tokens Claude spends on a response, and the available levels differ by model. An effort sweep, which runs one prompt at each level, should drop any level that the chosen model lacks. The Effort documentation lists the models that support `max` and `xhigh`.